**Agent toolset domain filtering and its four departures from the Messages API**

`allowed_domains` and `blocked_domains` on the `web_search` and `web_fetch` entries of the Claude Managed Agents toolset (beta, header `managed-agents-2026-04-01`) limit which hosts those tools can reach. The field names match domain filtering on the Messages API server tools, but four rules differ:

1. A list holds no more than 64 domains.
2. A `web_fetch` domain cannot include a path.
3. Every domain must be ASCII.
4. The toolset does not offer `max_uses`, `citations`, or `cache_control`.